Writing a new resource for the beta Anthropic Terraform provider usually raises two needs: the exact list of arguments and a configuration known to work. The argument list is on that resource's Terraform Registry page, and also in the provider's GitHub repository in the `docs/resources/` directory. Working configurations are in that repository's `examples/` directory. The repository's name is `anthropics/terraform-provider-anthropic`.